**I've managed retail ads by hand for years, and the daily bid and budget tuning eats my time. Does Adspirer Retail Media Ads take on that ongoing part, or only the launch?**

It takes on the ongoing part too, according to its listing on the Claude marketplace. Adspirer Retail Media Ads manages bids, placement multipliers and dayparting. On the budget side, it paces spend across the day and shifts budget toward what is converting. The plugin also writes and refreshes ad copy and headlines. When something needs a human call, it flags the matter for you. The listing attaches one condition to all of this: the plugin needs your approval on every spend-affecting change.